A reviewer can approve a contract issue without escalating only after three checks come back negative. The first looks for an automatic trigger, which goes to the person named for it. The second compares contract value with the reviewer's threshold and sends an over-limit deal to whoever holds authority at that dollar level. The third asks whether the term deviates beyond all documented fallbacks, in which case it goes to whoever can approve non-standard terms. This ordered sequence is the matching step of the escalation-flagger skill in the commercial-legal plugin of Anthropic's claude-for-legal repository.